Yuki coordinates audit preparation at a design-software firm and does not write code. A colleague has just installed a plugin that links Claude to the firm's compliance platform, and Yuki worries that she will have to memorize commands before it is any use to her.

The plugin is the Vanta plugin for Claude, and after installation it is used by asking questions in plain language. Its listing suggests four prompts to try:

- "What's my SOC 2 completion status?"
- "Show all my most important failing tests"
- "Draft a PR to fix my infrastructure misconfigurations within this repo"
- "Summarize our gaps ahead of the audit"

The first and last fit Yuki's audit preparation. The third, in which PR stands for pull request and repo for code repository, suits the engineers she works with. The listing directs users to the Vanta Help Center to learn more.